**Claude Desktop 5.1231.0: migration for users with no sessions**

Claude Desktop 5.1231.0 brought the work of users who had projects, scheduled tasks, or instructions but no sessions to devices that had migrated to the Enterprise Admin Console on an earlier release. This requires automatic import (the **Automatically import earlier third-party sessions** switch) to be on. Projects and scheduled tasks that the user made again appear twice. A migrated task that was turned on runs as well as the new task, and it can arrive on the **Auto** permission mode unless `autoModeEnabled` is `false` when the device updates.